**Does structured JSON stream differently depending on the Claude model?**

*I'm fairly new to the Claude API. I stream schema-constrained JSON from Claude Fable 5.2 and from a newer model, and the Fable stream arrives in noticeably tinier bits. Have I misconfigured something?*

Nothing in that description points to a misconfiguration. Structured outputs, where Claude's output follows a JSON schema you supply, stream in smaller pieces on earlier models than on later ones. The earlier group covers Claude Mythos Preview and any model with a version number up to and including 5.5, which takes in Claude Fable 5.2. If your client assumes a certain piece size, keep in mind that the size differs between the two groups.